**Can I scan uploaded file bytes from an Inference hooks prompt frame?**

*I expected base64 somewhere in the attachment so I could run it through my scanner.*

A prompt frame, the request sent to your AI security server before inference, never holds raw attachment bytes. In Inference hooks, which are limited to Claude Enterprise organizations, an `attachment` block describes the file with `file_name` (the original name or path), `media_type`, and `size_bytes` (the original file's size). When available, `text` holds its text content, such as extracted document text, an audio transcript, or link metadata.

```json
{
  "type": "attachment",
  "file_name": "q2-report.txt",
  "media_type": "text/plain",
  "size_bytes": null,
  "text": "Q2 revenue grew 14% quarter over quarter..."
}
```

Only a file frame, sent in organizations with **Check files** on, can hold a file's bytes.